**Creating an ECDSA key with `ssh-keygen -t ecdsa -b 384`**

`ssh-keygen -t ecdsa -b 384` creates the ECDSA key to add alongside a DSA key when Claude Desktop reports a DSA key problem for SSH. On Windows, run it in PowerShell. Accept the default file name. If the command asks whether to overwrite a file, enter `n` and continue with your existing `id_ecdsa` key. Then `ssh-add` loads the key into the SSH agent. Leave the DSA key in place, since the agent may have its only copy.

```powershell
ssh-keygen -t ecdsa -b 384
ssh-add
```